A platform engineer plans to offer her company a dozen instruction packages for Claude. Her concern is whether all that text sits in front of Claude in every conversation, even when it is irrelevant.

Skills handle this through progressive disclosure, which the skill-creator guide in the plugin-dev plugin (anthropics/claude-plugins-official) describes as a three-level loading system for managing context efficiently:

1. Metadata, the skill's name and description, is always in context and takes about 100 words.
2. The body of `SKILL.md`, the skill's instruction file, loads when the skill triggers and is under 5k words.
3. Bundled resources load as needed by Claude, with their size given as unlimited.

For the engineer, only the short metadata of each skill is permanently present. A skill's instructions enter the context when it triggers, and its bundled resources follow when Claude needs them.